**`evaluation_results_one.json`**

`evaluation/json_results/evaluation_results_one.json` holds the baseline summary in the Claude Cookbook guide "Retrieval augmented generation" (July 2, 2024). The Python code writes it with `json.dump`, labeling the method "Basic RAG" and recording five aggregate metrics. The guide's charting helper, `plot_performance`, reads this folder and expects this format.

```python
with open("evaluation/json_results/evaluation_results_one.json", "w") as f:
    json.dump(
        {
            "name": "Basic RAG",
            "average_precision": avg_precision,
            "average_recall": avg_recall,
            "average_f1": f1,
            "average_mrr": avg_mrr,
            "end_to_end_accuracy": e2e_accuracy,
        },
        f,
        indent=2,
    )
```